"I have an ID starting with `msg_` and I want the conversation saved to disk," says a developer at a crop-advice service for farmers. The ID came from a Safety Case, the review item that Anthropic sends with a list of flagged messages.

One call in the Python SDK fetches it through the Safety Cases API, which is in beta. The argument is the message's `item_id`, and `to_json()` turns the result into JSON ready for a file:

```python
import anthropic

client = anthropic.Anthropic()

item = client.beta.compliance.review.items.retrieve("msg_01XFDUDYJgAACzvnptvVoYEL")

with open("flagged_message.json", "w") as f:
    f.write(item.to_json())
```

The client takes no key here. On Claude Platform, the SDK gets an access token with the `flagged_messages:read` scope from the CLI sign-in or federation settings, provided that overriding variables such as `ANTHROPIC_API_KEY` are unset.